# House style guide: how we word reasoning instructions for Claude

These conventions apply to prompts that our team sends through the Claude API. Three techniques improve how Claude works through a problem, and each has a rule below, followed by one about vocabulary.

## State the goal, skip the procedure

Write a general instruction such as "think thoroughly" in place of a numbered plan. The short version often yields better reasoning, because Claude's own approach frequently exceeds what a person would have prescribed. A reviewer who sees a hand-written sequence of reasoning steps should ask whether a general instruction was tried first.

## Teach by worked example

Multishot examples are several solved cases placed in the prompt, and they shape how Claude handles similar problems in its thinking blocks. Every example has three parts: the problem, the method to apply, and the expected answer.

## End with a check, except on Claude Opus 5

Close the prompt with a line in this form:

```text
Before you finish, verify your answer against [test criteria].
```

Fill in real criteria. The line catches errors reliably, and coding and math tasks gain the most. Delete it from any prompt bound for Claude Opus 5. That model verifies its work well unprompted, and the instruction can cause over-verification, which costs additional tokens and latency.

## Choose verbs carefully on Claude Opus 4.5

When thinking is off, Claude Opus 4.5 is particularly sensitive to the word "think" and its variants. In that configuration, try "consider," "evaluate," or "reason through." A prompt that says "think thoroughly" elsewhere might read "reason through this thoroughly" for Claude Opus 4.5 with thinking off.